A tech lead, Viktor, lets Claude Code delegate work to subagents and sometimes runs an agent team. He wants a timeline of who began working, who finished, and which teammate is about to sit idle. Scrolling through the conversation to reconstruct this is slow.

Three hook events supply those timestamps. Hooks are user-defined handlers that Claude Code executes automatically at points in its lifecycle. `SubagentStart` fires when a subagent is spawned, and `SubagentStop` fires when a subagent finishes. `TeammateIdle` concerns agent teams: it fires when a teammate is about to go idle, which is before the idle state begins.

Viktor points an HTTP hook for each of the three events at his small timeline service. Claude Code delivers JSON context about each event as the POST request body, and the service stores it with the arrival time.